A survey-analysis product lists its Claude Managed Agents sessions without trouble. When the developer points the same fetch-everything function at Message Batches, it finds no `next_page` to follow and quits after one response.

Message Batches belongs to a different pagination family on the Claude API, along with Models and several Admin API endpoints. The two schemes share no cursor names:

| | Request takes | Response returns |
|---|---|---|
| Most Managed Agents lists (beta) | `page` | `next_page` |
| Message Batches, Models, several Admin API endpoints | `after_id` / `before_id` | `has_more` / `first_id` / `last_id` |

The function needs a second path that sends `after_id` or `before_id` and reads `has_more`, `first_id` and `last_id`. Field names alone can mislead, since some `page`-scheme endpoints also return `has_more`. Each endpoint's reference page lists its exact pagination fields.